**Talking to an agent while a slow tool runs**

Suppose a deploy is under way and you want the agent to draft a release note now. Your client launches the deploy in the background on seeing `agent.custom_tool_use`, sends the new request as a `user.message`, and reports the outcome later with this Python SDK call:

```python
client.beta.sessions.events.send(
    session_id,
    events=[
        {
            "type": "user.custom_tool_result",
            "custom_tool_use_id": call_id,
            "content": [{"type": "text", "text": text}],
            "is_error": is_error,
        },
    ],
)
```

The `call_id` value is the `id` of the tool use event. This start, message, then answer sequence is the client pattern for async tools in Claude Managed Agents, which is in beta.